**Is the Mixpanel connector for Claude meant only for answering analytics questions in isolation, one chat at a time?**

No, its listing in the Claude marketplace describes something broader. The listing presents Mixpanel as "persistent context" and says that, with it, "Claude can reason about your product data alongside your code, documents, and decisions, across any conversation." Two claims sit in that sentence. One is about combination: product data from Mixpanel is considered together with a user's code, documents and decisions. The other is about reach: this applies across any conversation, not just a single one. Both are the listing's own description of the connector, which also supports direct querying and analysis of Mixpanel data in Claude.